# Connector usage in the Claude API

An administrator who wants to know which connectors an organization's members use can ask the Claude API through Get Connector Usage, one of its beta organization analytics endpoints. The request is `GET /v1/organizations/analytics/connectors`. It returns usage metrics for each connector, sorted by connector name unless another sort is requested, and it delivers long results in pages linked by a cursor.

Two conditions govern access. The organization has to be on a Claude Enterprise plan, and the API key that makes the call has to carry the `read:analytics` scope.

The simplest request asks about one day, named with the optional `date` query parameter:

```
GET /v1/organizations/analytics/connectors?date=2026-06-10
```

The value is a UTC date written as YYYY-MM-DD, and the earliest day accepted is 2026-01-01. A second parameter, `starting_date`, opens a range of days in place of a single one. A request uses either `date` or `starting_date`, never both.

The names in the response are normalized, which means that different spellings of one connector's name, arriving from different sources, are reduced to a common form. "Atlassian MCP server" and "mcp-atlassian", for example, both show up as "atlassian". A report that expects the original spelling should look for the normalized name.

Recent data takes time to arrive. The typical lag is one day, though it varies by query, and a request for a day that is too recent fails with an error that names the latest day available.